The breached server is already powered off, and Amara, who manages integrations for a logistics company, asks whether the logins that her team's Claude Code sessions use for outside services are safe now.

The server ran a self-hosted Agent Proxy, and shutting it down is only the first stage of the response to an exposed proxy machine. Everything the proxy had or saw counts as exposed, so the second stage is to rotate every credential that the old proxy could read. Amara's list has to include three groups:

- Bundle credentials, meaning those saved in a Claude Tag bundle.
- The credentials of each connector that was added without a bundle.
- Sign-ins that sessions sent through the proxy.

Once these are rotated, her team moves on to setting up a new proxy.